**Q: We run both a Claude Enterprise organization and an API organization. My understanding is that the role names I can filter on in the Anthropic Terraform provider aren't the same for both. True?**

True. For the `anthropic_organization_user` data source in the Anthropic Terraform provider, the values accepted by the `find_one_by.roles` filter depend on the organization type. Console and API organizations accept `user`, `developer`, `billing`, `admin` and `claude_code_user`. Claude Enterprise organizations accept `user`, `owner`, `primary_owner`, `membership_admin` and `managed`. Only `user` appears in both lists. A configuration for your API organization might filter on `billing`, while one for your Claude Enterprise organization might filter on `primary_owner`. In either case, multiple values are OR'ed together and an empty list matches nothing.